To recover a tool call that ran out of tokens partway through, repeat the Claude Messages API request with more room. When strict tools are not in use, two signals identify the case: the stop reason is `"max_tokens"`, and the final content block has the type `"tool_use"`. In Python, keep the conversation and tool definitions the same and enlarge only the limit:

```python
if response.stop_reason == "max_tokens" and response.content[-1].type == "tool_use":
    response = client.messages.create(
        model="claude-opus-5-6",
        max_tokens=4096,
        messages=messages,
        tools=tools,
    )
```

The value 4096 is an example of an increased limit. This approach is for requests that don't enable the Resumable Messages beta.